When fetching an issuer's JWKS calls for a custom CA to verify TLS, the Anthropic Terraform provider lets the configuration supply one in PEM format. The option is `ca_cert_pem`, and `anthropic_federation_issuer` accepts it under both `jwks.discovery` and `jwks.explicit_url`. A separate case arises when an identity provider's discovery URL is not the same as its `issuer_url`; the argument for that situation is `jwks.discovery.discovery_base`. Neither setting is required.